Buffering, for a web UI that shows a streamed Claude API response, means holding a few tokens and rendering them together. Its purpose is to avoid excessive DOM updates, the changes a page makes to its document tree each time it renders new text. Since a `content_block_delta` event fires for each token or chunk, rendering on every event produces many such updates. Buffering is a practice to consider for browser interfaces; terminal programs in TypeScript instead flush each delta at once with `process.stdout.write()`.